**When the terminal's own search finds nothing**

Diego, a database administrator, lives in tmux. He presses `Cmd+f` to look for an error that Claude Code showed earlier and gets no match, and tmux copy mode can't reach the old text either.

He is in fullscreen rendering, a research preview mode of the Claude Code CLI that keeps the conversation in the alternate screen buffer, where those tools can't see it. Since he relies on them constantly, the classic renderer fits better. It keeps the conversation in the terminal's native scrollback, so `Cmd+f` and tmux copy mode work as usual.

He switches by running `/tui default` in the conversation. Setting `CLAUDE_CODE_DISABLE_ALTERNATE_SCREEN=1` would force the classic renderer regardless of the saved `tui` setting. Neither affects background sessions opened from agent view or `claude attach`, which always render fullscreen.